**Q: How long should a decision record be? And what if the decision turned out badly?**

According to the stakeholder-update skill in Anthropic's product-management plugin, an Architecture Decision Record (ADR), the document that captures an important decision for future reference, should be short. Its wording is "One page is better than five." A decision that looks wrong in hindsight is still okay to document. The skill's advice for that case is to add a "superseded by" link, and the ADR format it supplies has a matching status option:

```
## Status
[Proposed / Accepted / Deprecated / Superseded by ADR-XXX]
```